# Disabled, deleted, expired: how a Compliance API key stops working

A key that once authenticated against the Claude Compliance API can stop in three ways, and only one of them is reversible. All three produce a 401 with the type `authentication_error`.

**A disabled key** returns `API key has been deactivated.` and can be switched back on. For a Compliance Access Key (`sk-ant-api01-...`), open **Organization settings** in claude.ai and choose **API**, at `claude.ai/admin-settings/api-access`. For a Console Admin API key (`sk-ant-admin01-...`), use the Admin keys page of the Claude Console at `platform.claude.com/keys/admin-keys`. Centralized Management changes the route for one case: when the parent organization is enrolled in it, a key that works across all organizations is re-enabled by a parent organization owner, at `admin.claude.com/api-keys`.

**A deleted key** returns the very same message, so the response alone does not separate it from a disabled one. Deletion is permanent. The key cannot be restored, and the integration needs a newly created key.

**An expired key** returns `API key has expired.` This applies to Console Admin API keys whose expiration date has passed, and the fix is a new key. Compliance Access Keys are not created with an expiration date.

Suppose a nightly job starts failing with the deactivated message after an administrator tidies up old keys. If the administrator only disabled the key, re-enabling it lets the job resume with its stored secret. If the key was deleted, the job must move to a new one.

A third 401 message, `API key is invalid.`, describes none of these states. It means the value sent does not match a usable key.